# The model-update skill: purpose, triggers and structure

Anthropic's GitHub repository anthropics/financial-services contains an agent plugin called earnings-reviewer, and one of that plugin's skills is model-update. The skill is a file of written instructions for Claude, stored at `plugins/agent-plugins/earnings-reviewer/skills/model-update/SKILL.md`. Its job is to bring a financial model up to date when new data arrives, whether that data is quarterly earnings, management guidance, a macro change or a revised assumption. Once the data is in, the skill adjusts estimates, recalculates valuation and flags material changes.

The skill is intended for three moments: after earnings, after a guidance update, and whenever assumptions need refreshing. Six phrases are listed as its triggers: "update model", "plug earnings", "refresh estimates", "update numbers for [company]", "new guidance" and "revise estimates".

Work proceeds through six named steps, in this order:

1. Identify What Changed
2. Plug New Data
3. Revise Forward Estimates
4. Valuation Impact
5. Summary & Action
6. Output

The sequence moves from cause to consequence. Claude first establishes why the model needs updating, then enters the new figures, carries them into the forecasts and revalues the company, and only then writes up what the change means.

The sixth step names three deliverables. The first is an updated Excel model, which is produced only if the user provides the existing model. The second is an estimate change summary, written in markdown or Word. The third is an updated price target derivation.